Servers whose tools return an interactive chart, form or dashboard inline in the chat tend to get meaningfully higher adoption and retention than text-only servers, Anthropic reported in April 2026. Developers can use such interfaces to put their product's UI in front of agents or end-users at the moment it matters. The mechanism is MCP Apps, the Model Context Protocol's first official extension, which Claude.ai and Claude Cowork support along with many other AI tools.